`client.Beta.MemoryStores.MemoryVersions` is a beta sub-service of the Anthropic Go SDK for the memory versions in a memory store, and it has three methods: `Get`, `List` and `Redact`. `List` takes the `memoryStoreID`, calls GET /v1/memory_stores/{memory_store_id}/memory_versions and returns `*pagination.PageCursor[anthropic.BetaManagedAgentsMemoryVersion]`. `Get` takes the `memoryVersionID` and calls GET /v1/memory_stores/{memory_store_id}/memory_versions/{memory_version_id}.

```go
client.Beta.MemoryStores.MemoryVersions.List(ctx context.Context, memoryStoreID string, params anthropic.BetaMemoryStoreMemoryVersionListParams) (*pagination.PageCursor[anthropic.BetaManagedAgentsMemoryVersion], error)

client.Beta.MemoryStores.MemoryVersions.Get(ctx context.Context, memoryVersionID string, params anthropic.BetaMemoryStoreMemoryVersionGetParams) (*anthropic.BetaManagedAgentsMemoryVersion, error)
```